Claude Desktop on 3P remembers a proxy once it has been given one for the inference endpoint. It goes on handing that proxy to new sessions for as long as the OS or PAC (proxy auto-configuration) answer is a direct connection, a SOCKS proxy, or no answer at all. New sessions can therefore still use the proxy after the device has left its network. Local Code sessions are an exception: when the answer is a direct connection, the app can skip an unreachable proxy for them.